No ad account has to be connected to research competitors' ads with one of the plugins in the Claude marketplace, according to its developer's listing. The claim comes from Markifact, and it applies to the plugin named Ad Library by Markifact, which searches the Meta Ad Library and other ad libraries from within Claude.